"Whose permissions does this script run with?" A developer inheriting a bakery chain's menu-translation pipeline asks this after finding three different Claude credentials in its configuration.

On Claude Platform, the answer depends on the type of each Developer API key, the secret that accompanies every request to Claude:

| Key type | Acts as |
| --- | --- |
| Personal key | The person who owns it, with that person's roles |
| Service account key | Its service account |
| Workspace key (legacy) | No one |

A translation step that uses a colleague's personal key therefore acts as that colleague and carries their roles. A step with a service account key acts as the service account instead of any person. A step with a workspace key has no identity behind it, and because that type is legacy, new integrations should use a personal or service account key.